**Lifecycle hooks compared with Claude Code hooks**

Lifecycle hooks and Claude Code hooks are two different mechanisms despite the shared word. Lifecycle hooks belong to the runner in a Claude Code self-hosted environment, which is in public beta on Team and Enterprise plans. They run on the runner, around the session, and replace stages of its per-session pipeline, such as `checkout`. Claude Code hooks, by contrast, run inside the session itself.